**`forceLoginOrgUUID`**

`forceLoginOrgUUID` is a Claude Code setting that pins claude.ai logins to your organization. Its scope is `Any file`, so it can be written in user, project, local, or managed settings, but only managed settings enforce it. A value in `~/.claude/settings.json`, `.claude/settings.json`, or `.claude/settings.local.json` is allowed without being enforced.